How often will the phone buzz? A locksmith-dispatch service's only developer is wiring Anthropic's bucket warnings to text messages and fears an alert every day until a problem is fixed, or one every few minutes.

Neither is the design. In organization webhooks, a beta feature on the Claude API, `external_storage.failed` reports that a customer-owned storage bucket failed Anthropic's daily check. It usually arrives about 15 minutes after the check that fails. While the bucket keeps failing, later checks don't send it again, so any reminders must come from the developer's own system, and silence doesn't signal a repair.

The 15 minutes count from the check, not from the breakage. The check runs once a day, so the event can come a day or more after the change in the bucket. When hunting for the cause, review at least that far back.